Generating, improving, and templatizing prompts were once handled on Claude Platform by three experimental endpoints, and calls to them return an error after their removal. Anthropic gave notice on July 17, 2026 that they would retire on August 17, 2026, together with the Claude Console's legacy Workbench. Known as the experimental prompt tools APIs, they were `/v1/experimental/generate_prompt`, `/v1/experimental/improve_prompt`, and `/v1/experimental/templatize_prompt`, in the order of those three tasks.